**Bundle Targets in the Claude Tag API**

Among the Claude API's beta organization resources for Claude Tag, a Bundle is put to use in Slack by attaching it to a target. The operation is called Attach Bundle:

```
POST /v1/organizations/claude_tag/bundles/{bundle_id}/targets
```

The path parameter `bundle_id` is the Bundle's identifier, which starts with `capp_`. The target named in the body is either a Slack channel or a Slack workspace, and that choice sets the Bundle's reach. Attached to a channel, a Bundle can be used in that channel only. Attached to a workspace, it can be used in the workspace and in every channel in it.

A successful call returns a Bundle Target, whose type name is `BetaClaudeTagBundleTarget`. A Bundle Target is one link between one Bundle and one place, so a Bundle attached to three separate channels has three Bundle Targets. The type is a union of two objects, `BetaClaudeTagSlackChannelBundleTarget` and `BetaClaudeTagSlackWorkspaceBundleTarget`, and more types of target can be added.

Both objects share three fields:

- `type` is `"slack_channel"` or `"slack_workspace"`.
- `id` identifies the Bundle Target itself.
- `created_at` is a date-time string for when the Bundle was attached.

The fourth field depends on the type. A channel target carries `slack_channel_id`, which starts with `slch_` and is the channel object's `id`, not Slack's `channel_id`. A workspace target carries `slack_workspace_id`, which starts with `slws_`.